**Q: Our dashboard prints the advisor tool's advice for debugging. Anything to watch for if I point the advisor at `claude-fable-5-2`?**

Yes, and it affects that dashboard directly: a Claude Fable 5.2 advisor returns its advice encrypted. Any code that reads the advice text needs review against the advisor tool's result variants before you switch.

Compatibility is the easy part. With the advisor tool, which is in beta, every executor model (the model that runs your request and receives the advice) accepts `claude-fable-5-2` as the advisor's `model`. You can therefore upgrade the advisor alone and leave your current executor in place. Changing the advisor's `model` is an edit to `tools`, so make the change in new conversations.